**Defaults for the Docs, Slides and Design templates**

Docs, Slides, and Design are Claude artifact templates, the starting points users pick when creating an artifact. All three are on by default on Team plans. On Enterprise plans they turn on by default on October 15, 2026. An Enterprise admin who doesn't want one of them on should turn it off before that date, under Templates in Organization settings > Artifacts.